Which fields are required, and which can be left out? In HL7 FHIR R4, a healthcare data exchange standard, cardinality rules answer that question. A developer who wants Claude Code to know those rules, along with how FHIR resources are structured, can use the FHIR Developer agent skill, which brings both kinds of knowledge into Claude Code.